**Showing another participant's video when it starts**

Rendering a peer's video in a web Zoom Video SDK app takes two moves: `stream.attachVideo()` returns an element, and the app appends that element to the participant's container on the page. When the peer's action is anything other than `'Start'`, the app calls `await stream.detachVideo(userId)` instead. In the Session Join Pattern of the Zoom plugin for Claude, both branches live in one listener that is marked critical for rendering, the one for `peer-video-state-change`.

```javascript
// payload.action === 'Start'
const element = await stream.attachVideo(userId, VideoQuality.Video_360P);
document.getElementById(`video-${userId}`)?.appendChild(element);
```